Last month's bulk product descriptions can still be downloaded by an online furniture store's service role, and this surprises the developer. He had added an IAM Deny for `aws-external-anthropic:CreateBatchInference` and `aws-external-anthropic:CreateFile` on the store's workspace in Claude Platform on AWS, and he expected files and batches to be out of reach entirely.

The policy is working as written. Those two actions cover only the creation of batches and files. Get, list, cancel and delete are separate IAM actions, and a Deny affects them only when they are named in it.

His role also holds the managed `AnthropicInferenceAccess` policy. Its `Get*` wildcard includes `GetBatchInference`, which authorizes both reading batch metadata and downloading batch results. To stop those downloads, he adds `aws-external-anthropic:GetBatchInference` to the Deny's action list. Any other file or batch action he wants blocked, such as `GetFile` or `ListFiles`, has to be listed as well.